**Getting untidy monday boards back in order**

Marcus handles sales operations at a commercial cleaning firm. The monday boards he inherited are full of messy records, he can't tell which boards are in the worst shape, and the account managers' meeting notes never make it onto the deals they concern.

According to its Claude marketplace listing, the monday CRM plugin has an answer for each problem. The plugin can audit board health, which addresses his question about the state of the boards. It can clean up messy data in bulk, so records are handled many at a time. It can also turn meeting notes into deal updates.

Marcus could ask for these in plain language, which is how the plugin is operated: an audit first, then a bulk cleanup, then deal updates made from the latest notes.